Forty seconds pass, on a typical run, between a teacher uploading an essay and a grading assistant returning feedback through several Claude API calls. The developer wants to know where those seconds go before touching any code.

A task's wall-clock time decomposes approximately as:

```
task time = calls × time to first token + output tokens ÷ output speed + everything else
```

Time to first token is how long after a request is sent the response starts, and each call pays it. Output tokens include thinking, and output speed is tokens per second between the first token and the last. Everything else is whatever happens outside the model, such as tool execution or the network.

He can fill in each term from his logs and see which is largest. The equation is first-order, so it suggests which change to try first, and measurement decides whether that change helped.